Asking Claude from inside an artifact, the Artifacts beta that Anthropic announced on November 30, 2026, counts against the user's plan usage limits. The timing matters: usage begins as soon as the user starts typing a request. This applies to the Pro, Max, and Ultra accounts that receive the beta and use the Claude icon in an artifact's corner to ask for a change.